Experience with capital markets systems, the FIX protocol and REST APIs is what Anthropic asks of the 1-2 full-time-equivalent (FTE) integration developers on a financial institution's agent project. DevSecOps and financial services compliance experience is required of the 1 platform engineer, and AWS certification of the 1 cloud engineer. The 1-2 AI/ML engineers need LLM experience, Python and some knowledge of financial markets. Together these four roles form the core technical team in the resourcing suggestions of Anthropic's financial services guide to building autonomous AI agents.